Inside a podcast-transcript editor sits a file of hand-typed constants: context size, output cap and supported features for each Claude model that the product uses. Whenever the team adds a model, someone copies numbers from a web page, and a typo once caused long transcripts to be cut short.

The Models API removes the copying. It lets a program query a Claude model's limits and capabilities directly, and this includes Claude Opus 5.5 (`claude-opus-5-5` on the Claude API). The editor can ask for the values in code and use them to decide how much transcript to send.

For a sanity check, the published figures for Claude Opus 5.5 are a 1M-token context window and a 128K-token maximum output on the synchronous Messages API, with text and images accepted as input.